**Timeline: an analysis from write-up to re-run**

The advice in the `/validate-data` skill of Anthropic's Data Analyst plugin can be arranged along the life of an analysis.

**While writing it up.** Any non-trivial analysis should be documented for reproducibility. The skill's markdown template runs through Question, Data Sources, Definitions, Methodology, Assumptions and Limitations, Key Findings, SQL Queries and Caveats.

**While writing code that may be reused.** SQL or Python of this kind gets a descriptive header. The skill's sample docstring, written for a monthly cohort retention analysis, states the analysis name, author, date, data source, purpose, assumptions and output. It also records when the code was last validated and with what result, in this line:

```
Last Validated: [Date] -- results matched dashboard within 2%
```

**When saving the work.** Queries and code go into version control (git) or a shared docs system, with a note of the date of the data snapshot used.

**Before presenting.** The skill advises running `/validate-data` ahead of any high-stakes presentation or decision. It extends the advice to quick analyses, saying that a sanity check "takes a minute and can save your credibility."

**If problems turn up.** Fix them, then validate again.

**At delivery.** Share the validation output together with the analysis to build stakeholder confidence.

**On a later re-run.** When the analysis is repeated with updated data, document what changed and why. Recurring analyses should link to their prior versions so that trends can be compared.